`messages.parse()` and its beta counterpart `beta.messages.parse()` accept no `stream` argument in the `anthropic` Python SDK 1.x. Setting `stream=True` on them in 0.x never streamed anything. The fix depends on the old value. With `stream=False`, the argument is simply deleted. With `stream=True`, the call moves to the `messages.stream()` helper, which supports the same structured-output types, such as a Pydantic class `Order`.

```python
# 0.x
result = client.messages.parse(..., output_format=Order, stream=True)

# 1.x
with client.messages.stream(..., output_format=Order) as stream:
    message = stream.get_final_message()
```